To carry on planning in a resumed conversation in the Claude Code VS Code extension, check the permission mode before typing anything. From v2.1.246, Claude Code brings plan mode back for a conversation that finished in that mode, though certain extension configurations, for example having `permissions.denyInsteadOfPrompting` on, also require that you entered the mode in extension version 2.1.335 or newer. When it hasn't come back, set the permission mode to **Plan** yourself ahead of your next message.